# Code review: an acknowledgement script for Claude Platform on AWS

The change under review is a bash script that acknowledges a work item, a unit of work in a self-hosted environment, through the beta Acknowledge Work endpoint. It then tries to read a credential from the response.

```bash
RESPONSE=$(curl https://aws-external-anthropic.$AWS_REGION.api.aws/v1/environments/$ENVIRONMENT_ID/work/$WORK_ID/ack \
    -X POST \
    -H 'anthropic-version: 2026-10-21' \
    -H 'anthropic-beta: managed-agents-2026-04-01' \
    --aws-sigv4 "aws:amz:$AWS_REGION:aws-external-anthropic" \
    --user "$AWS_ACCESS_KEY_ID:$AWS_SECRET_ACCESS_KEY")
SECRET=$(echo "$RESPONSE" | jq -r '.secret')
```

**Route: approved.** The method and path match `POST /v1/environments/{environment_id}/work/{work_id}/ack`, and both string path parameters are filled in.

**Host and signing: approved.** Claude Platform on AWS uses the regional host `aws-external-anthropic.$AWS_REGION.api.aws`. The `--aws-sigv4` value and the `--user` pair of access key ID and secret access key are in the right form.

**Headers: change requested.** Anthropic's example request for AWS sends two headers that this script leaves out. Add them:

```bash
    -H "x-amz-security-token: $AWS_SESSION_TOKEN" \
    -H "anthropic-workspace-id: $ANTHROPIC_AWS_WORKSPACE_ID"
```

**Reading `secret`: change requested.** The response is a `BetaSelfHostedWork` object, and its `secret` field is the credential payload an environment worker uses to execute the item. That payload may be present when polling for work. On all other retrieval paths it is null, so the last line looks for the credential in the wrong response and should be removed.

**Scope: question for the author.** The pre-built environment worker in the SDKs and CLI already calls this endpoint automatically, and direct invocation is not needed. Please explain what the script adds.